With so much developer feedback to analyze, one of Jess Yan's agents splits the research among multiple agents running in parallel, waits for them to return results, and synthesizes what they found. Its task is to report common themes in the latest feedback from a specific list of domains, using the pre-built web search tool and guidance on focus areas. Yan built it on Claude Managed Agents, the product she manages, and "Product development in the agentic era" lists it under developer sentiment monitoring.